Zero Data Retention, the HIPAA configuration applied to Claude Code and Cowork, and customer-managed encryption keys (CMEK) share one consequence for code review in Claude Code. An organization that has any of them in place cannot use the deeper review that runs in the cloud. Its developers can check their changes with `/code-review`, which performs a local review in the session. The cloud feature that these settings block is ultrareview, normally started with `/code-review ultra`.